"It isn't in this one, so let me check the other" is the kind of read that is ruled out when several platforms could hold a household's liquid book, because the answer is the advisor's to give. Claude may not guess or combine two platforms' liquid figures either. It puts the question as soon as the alternative-investment reads are back, regardless of whether they matched, returned `NOTHING FOUND` or failed, and ahead of every liquid read. Lacking an identified household, it uses the advisor's own wording of the name. Anthropic's Claude for Financial Advisors plugin states this in its alts-brief skill.